Token usage in the Claude API's beta Get Token Usage By Dimension report can be split by where inference ran: `us` or `global`. A third possibility is that the region isn't set, in which case the grouped row can show null, and the filter `inference_geos[]=not_available` selects exactly that usage. The dimension that provides this split is called `inference_geo`.

```
GET /v1/organizations/analytics/usage?starting_at=2026-03-01T00:00:00Z&group_by[]=inference_geo
```